**Allowing user-created skills in Claude Desktop**

Whether user-created skills are allowed in Claude Desktop is a true-or-false decision that administrators gained control over on 2026-08-04, when v1.25927.0 was released. A JSON configuration, from a local file or a bootstrap server, holds the value at `workspace.skillCreationEnabled`. Through MDM, as a plist or registry entry, the key is simply `skillCreationEnabled`.

```json
{
  "workspace": {
    "skillCreationEnabled": true
  }
}
```